**We have a few hundred prompts tuned for Claude Opus 4.7. My manager thinks switching to Opus 4.8 means rewriting all of them. True?**

No. Claude Opus 4.8 performs well on existing Claude Opus 4.7 prompts without changes, so you can begin by running your current prompts as they are. A handful of behaviors most often need tuning afterward, such as response length, the effort setting and how readily the model calls tools, and those are worth checking against your own workloads. If you need to make the case for the move, Claude Opus 4.8 has particular strengths in four areas: long-horizon agentic work, knowledge work, vision and memory tasks.